The office coordinator at a veterinary clinic is tired of how long new-patient intake takes, and he wonders whether he has to learn special wording before Claude will help him fix it. Ordinary complaints are enough. Anthropic's Operations plugin, published in the GitHub repository anthropics/knowledge-work-plugins, includes a skill called process-optimization, a set of instructions for analyzing and improving business processes. Its description lists five trigger phrases: "this process is slow", "how can we improve", "streamline this workflow", "too many steps" and "bottleneck".

The exact phrases are not the only way in. The skill is also triggered when the user describes an inefficient process they want to fix. The coordinator could write "our intake has too many steps", or he could simply explain where intake drags and say that he wants it fixed.